Users of a smart-speaker hobby project often ask two things in one breath, such as the forecast and a quick sum. The maker's workaround splits each sentence with a regular expression and routes the halves to separate Claude calls.

A single tool runner removes the need for that split. This beta feature of the Anthropic Python SDK takes a list of tools and executes each one when Claude calls it. Here `get_weather` and `calculate_sum` are two functions decorated with `@beta_tool`:

```python
runner = client.beta.messages.tool_runner(
    model="claude-opus-5-6",
    max_tokens=1024,
    tools=[get_weather, calculate_sum],
    messages=[
        {
            "role": "user",
            "content": "What's the weather like in Paris? Also, what's 15 + 27?",
        }
    ],
)
for message in runner:
    print(message)
```

The combined question travels as one user message, and the runner looks after the request/response cycle and the conversation state.